**How can I tell ahead of time whether Claude Tag will refuse to remove a channel because Claude is still active there?**

Read `settings.enabled` from the `anthropic_beta_claude_tag_slack_channel` data source with this argument:

```hcl
include_inherited = true
```

It returns the settings that apply after inheritance instead of the stored ones, which matters because Claude is on when no settings level sets `enabled`.

If Claude is on, the Claude Tag API (beta, Claude Enterprise organizations only) refuses the removal with the error code `slack_channel_enabled`. Apply `enabled = false` in the channel resource's `settings` first, and remove the channel afterward. The exception is a restricted compliance configuration, such as zero data retention: there the API removes the channel while Claude is on, and you shouldn't change `enabled` first.